**One action, a pair of credential and rule events**

Three actions on a Claude Tag Bundle credential leave two Activity Feed events each, one about the credential and one about its rule: adding it, deleting it and changing its hosts. Among edits, a new name, new hosts or new `auth` is what `ccr_agent_proxy_credential_updated` reports. New hosts or paths for a credential, along with any change to a domain entry, are what `ccr_agent_proxy_rule_updated` reports. Edits may come from claude.ai or the Claude Tag API (beta, Claude Enterprise organizations).